**Q: I want to upload a Zoom local recording automatically from my Windows app. How do I tell when the file is done being converted?**

Wait until the encoder has both started and stopped. `zTscoder.exe` is the process Zoom uses to convert a local recording to MP4, and the Windows example in the partner-built Zoom plugin (anthropics/knowledge-work-plugins) tracks it with two flags:

```cpp
bool encoderHasStarted = false;
bool encoderFinished = false;

void monitorEncoder() {
    const std::wstring encoderProcess = L"zTscoder.exe";

    if (IsProcessRunning(encoderProcess)) {
        encoderHasStarted = true;
    }

    if (encoderHasStarted && !IsProcessRunning(encoderProcess)) {
        encoderFinished = true;
        uploadRecording();
    }
}
```

`IsProcessRunning` is the example's helper that looks for a process by name. Seeing the encoder run sets `encoderHasStarted`. The encoder's absence alone doesn't count as finished: `encoderFinished` is set only after a start was observed. At that point you can upload or move the file.